**Worked example: drafting a changelog agent before any code exists**

Priya wants an agent that reads her team's issue tracker and drafts a weekly changelog. She is using Claude Managed Agents, which is in beta, and she is not yet sure what the configuration should be. She opens the visual agent builder in the Claude Console at platform.claude.com/workspaces/default/agents/create/, where an agent can be created, tested and revised interactively and only later run from code through the API.

The builder presents the four parts of an agent definition in turn: model and system prompt, MCP servers, tools, and skills.

*First pass.* Priya selects claude-sonnet-5-5 as the model. The system prompt is the agent's standing instruction, and she types hers into the full-width editor: group the changes by component and give each one a single line.

*Connecting the tracker.* Her team reaches its tracker through a remote MCP server. She enters that server's URL in the MCP servers field and completes authentication, which allows the agent to take action on her behalf.

*Trying it.* On the same page she starts a test session in the inline session runner, sends the message "Draft this week's changelog", and follows the event stream. The runner is the fastest check on whether a system prompt and a tool selection produce the intended behavior. She decides that bug fixes belong at the top, edits the prompt, and tests again.

*Keeping the result.* While she worked, Console displayed the API request equivalent to her settings. Now that the configuration satisfies her, she copies that request into her code.